**Coding and CodeableConcept in FHIR R4**

Coding and CodeableConcept are two FHIR data types for coded values, and the fhir-developer skill in Anthropic's Claude for Healthcare plugin distinguishes them. A Coding is direct: a `system` and a `code`. `Encounter.class` uses it:

```json
{"system": "http://terminology.hl7.org/CodeSystem/v3-ActCode", "code": "AMB"}
```

A CodeableConcept wraps codings in a `coding` array, here with a `text` label. `Observation.code` and `Condition.code` use it:

```json
{"coding": [{"system": "http://loinc.org", "code": "8480-6"}], "text": "Systolic BP"}
```

The skill counts a CodeableConcept in `Encounter.class` as a common mistake.